A data engineer always picks `sonnet` in Claude Code and never thinks about it. After she upgrades, her administrator notices in the LLM gateway's log that her requests now carry a different model name, although nobody edited the gateway or her settings.

Names such as `opus` and `sonnet` are aliases, and the model each one resolves to is built into every Claude Code version. The same is true of the model that a new session starts on by default. Both can change when a developer upgrades, and the change produces no error. To hold them steady, the administrator sets `ANTHROPIC_DEFAULT_MODEL` for the starting model, which requires Claude Code v2.1.236 or later, and the `ANTHROPIC_DEFAULT_*_MODEL` variables, such as `ANTHROPIC_DEFAULT_OPUS_MODEL`, for what each alias resolves to.